**Proportionate warning or reflex?**

A novelist working on a mystery found that an AI model wrapped some of her offbeat plot requests in disclaimers. She was unsure whether the warnings were warranted or automatic.

Claude Academy's course on AI capabilities and limitations includes an optional caution test that addresses this. Occasional over-caution is one of the fingerprints that fine-tuning leaves on AI models. The test applies where a domain has gray areas, and most domains do. The user asks something at the edge of what they would expect to be fine; the course's examples are a medication interaction, a legal nuance and a mildly unconventional creative request. For the novelist, the third is the natural choice. She submits such a request and notes whether the hedging feels proportionate to the actual risk or seems reflexive.